Two accountants at a digital-asset fund disagree on the last day of the month. One wants the fullest possible comparison of on-chain holdings against the books. The other only wants a quick check that opening quantity plus movements reaches closing quantity.

Both have a report in TRES Finance. The tres-report-advisor skill, from the TRES Finance plugin for Claude Code, calls Ledger Reconciliation (`RECONCILIATION_LEDGER`) the most comprehensive reconciliation report: it has 57 columns, 7 tabs and 5 check layers, and compares on-chain figures with book figures. That suits the first accountant. For someone who needs nothing beyond a simple roll-forward check, the skill says Asset Roll Forward (`ASSET_ROLL_FORWARD`) is lighter and faster, which answers the second accountant's need.